**Changing one of three agents means sending all three**

Picture a multiagent setup with three listed agents, one of which has just received a new version. Sending only that agent's entry would replace the list with that single entry, so the request includes the other two as well, each with its existing `version`. This is the rule for coordinator updates in the beta of Claude Managed Agents on Amazon Bedrock: the agent list in the update replaces the previous one.